**Why an action button shows "..." and cannot be clicked**

An action button in the Claude Agent SDK email-agent demo that reads "..." and is disabled has its `loading` prop set to true. Otherwise it displays the label of the action instance that the agent created, such as "Send payment reminder to ACME Corp for Invoice #2024-001". The longer description of the action goes into the `title` attribute and is not part of the button text. The Actions Specification (v2) puts this behavior in the `ActionButton` component, using these expressions:

```typescript
disabled={loading}
title={action.description}
{loading ? "..." : action.label}
```